**Q: We reach Claude through Microsoft Foundry, and a second team uses Google Cloud. Can both of us rely on the code execution sandbox? We may also try Claude Mythos Preview.**

Both teams can, provided they use the offerings where the tool is stable. The code execution tool, which lets Claude run Bash commands and work with files in a sandboxed container, has stable status on four platforms:

- Claude API
- Claude Platform on AWS
- Claude Models on Google Cloud (Anthropic managed)
- Microsoft Foundry (hosted on Anthropic)

Claude Mythos Preview has a shorter list. For that model, code execution is supported on the Claude API and Microsoft Foundry, so your Foundry team is covered and your Google Cloud team is not on the list.